The Synthflow connector, listed in the Claude marketplace, can manage the actions of AI voice agents built on Synthflow, a service for agents that make and take phone calls. Its listing names five kinds of action: SMS, call transfers, bookings, custom API calls and data extraction. A user manages these actions from their AI assistant, which the connector links to the Synthflow workspace.